**Q: My understanding is that the claude-md-improver skill expects every CLAUDE.md to contain its full list of recommended sections. Is that right?**

No, the list is a menu. The claude-md-improver skill, part of the claude-md-management plugin in Anthropic's claude-plugins-official repository, has a `templates.md` reference that recommends eight possible sections for a CLAUDE.md file: Commands, Architecture, Key Files, Code Style, Environment, Testing, Gotchas and Workflow. It introduces them with this instruction: "Use only the sections relevant to the project. Not all sections are needed."

A project with no required environment variables or setup steps can therefore leave out Environment. The reference's own minimal project-root template follows the rule, since it uses just three of the eight: Commands, Architecture and Gotchas.